**Code execution tool: billing when files are in the request**

The code execution tool preloads any files included in a Claude API request onto its sandboxed container. Because of that preloading, execution time is billed for the request whether or not Claude ends up calling the tool. This rule belongs to time-based billing, which applies when the request has no `web_search_20260209`, `web_fetch_20260209` or later version of them. The usual terms of that billing include a 5-minute minimum on execution time.